**Self-hosted sandbox workers: rules specific to Claude Platform on AWS**

A self-hosted sandbox worker (beta) on Claude Platform on AWS authenticates with IAM/SigV4 or an AWS-Console API key plus `AnthropicSelfHostedEnvironmentAccess`. Console environment keys do not work on this platform. Two functional limits apply as well. Sessions on self-hosted environments cannot attach memory stores, and the list endpoint `GET /v1/environments/{id}/work` is not supported, although the other work endpoints function.